Removing Anthropic's access is the second-to-last step in retiring a customer-owned Amazon S3 bucket from Enterprise Frontier Safeguards (EFS, beta) on Claude Platform. It means removing the bucket's IAM roles, and it comes only after the storage destination delete has succeeded. Anthropic looks in the bucket before finishing that delete, so the access has to remain while the delete is under way. After the access is gone, you can delete the bucket itself.